**I remember `claude remote-control` never prompting about trust, it just errored out. Has that changed?**

Yes. Before Claude Code v2.1.284, `claude remote-control` (alias `claude rc`), which starts Remote Control server mode, never asked whether to trust the directory, even when run in a terminal. From that version, it can ask a `Trust <directory>?` question. It still exits with `Error: Workspace not trusted` when it can't ask, for example when input or output is piped or redirected.

The home directory message changed earlier. Before v2.1.214, running the command there showed the generic message telling you to run `claude` first and accept the workspace trust dialog. That advice couldn't succeed, since trust for the home directory is never saved. The newer message tells you to use a project directory.